An operations engineer keeps a Claude Code session open on a workstation and has it repeat a status check on a schedule. She is planning a three-week migration and wants to know whether the repeating check will last that long or stop after a week as it used to.

Starting with Claude Code 2.1.330, recurring scheduled tasks and `/loop` run for up to 30 days instead of 7, as long as their session keeps running. They also say when they end.

One condition matters for her plan: tasks made before 2.1.330 still end at 7 days. Her existing check was created on an older version, so it keeps the 7-day limit. A recurring task she creates on 2.1.330 gets the 30-day limit, provided the session stays running.